**I assumed Anthropic built Maryland Community Compass on its own, since it shows up in the Claude marketplace. Is that right?**

Not quite. Maryland Community Compass was built by the Maryland State Innovation Team, working in partnership with Anthropic. It is the State of Maryland's own platform, a free neighborhood development resource that centralizes data insights, funding resources, and support for businesses and communities statewide. So the accurate credit names both parties: the Maryland State Innovation Team as the builder and Anthropic as its partner in the work. The Claude marketplace is where the platform is listed so that people can add it to Claude.